An engineering-operations dashboard at a game studio shows one programmer with five Claude Code records for an afternoon she remembers as a single task. The dashboard's author tries to merge them with a regular expression that picks apart the record IDs.

The count is plausible. In the Compliance API for Claude Enterprise organizations, a local session (a conversation run on a user's machine) maps to exactly one client session ID. Each time the programmer opens a new conversation in the client or clears its context, a new session record begins.

Parsing IDs is the fragile part. A value such as `clls_01HxKpLmNoPqRsTuVwXyZaBc` should be stored and compared as an opaque string, since its format might change without notice. To show a person's afternoon together, the dashboard can group the results of `GET /v1/compliance/apps/sessions/local` by `user.id` and order them by `created_at`.